**I'm not technical at all. When the Claude for Teachers lesson plan skill finishes, am I going to get a bunch of jargon about files, or something I can act on?**

The instructions call for plain words. Anthropic's `k12-lesson-plan-creation` skill, one of the skills included with Claude for Teachers, tells Claude to say what it made and where, and to give you the links. Claude is also told to let you know that you can print after exporting to PDF, and to ask you for any changes you want to make. The guide, `claude-artifact.md`, closes these handover instructions with "Don't talk about tools or formats."